Each derived number in an S&P Global earnings preview is stored with the formula that produced it and the inputs that went in. A row names the ticker and metric, gives the value, then lists formula and components, as in this sample for year-over-year revenue growth:

```
D,revenue_yoy_Q3_2025,+9.3%,(Q3_2025-Q3_2024)/Q3_2024,"Q3_2025=3810000000,Q3_2024=3486000000"
```

Such rows make up `/tmp/earnings-preview/calculations.csv`, which closes Phase 6 of the `earnings-preview-single` skill and which that skill designates the single source of truth for the report's numbers.